**`ccr_agent_proxy_anthropic_oidc_token_exchanged`**

`ccr_agent_proxy_anthropic_oidc_token_exchanged` is an activity type in Anthropic's Compliance API, returned by `GET /v1/compliance/activities`. It records that the Claude Code agent proxy, the component that injects credentials into requests Claude Code sessions send to approved external services, exchanged a minted identity token for short-lived credentials in the organization's own cloud. The activity exists only for exchange targets, such as "aws" and "gcp". A credential configured with the "direct" target never produces it, because that target has no exchange step.